# Resuming versus starting over on a message thread

Two situations on a message thread (beta, Anthropic Python SDK) look alike and behave differently. A thread is a conversation kept on the server and created with `client.beta.messages.thread(...)`.

## Case A: the reply stopped early and you resume it

With `resumption` enabled, the stopped call's arguments pass on to the resume, and credentials are among them. You can override them by passing new ones or by calling `thread.update()`. Three limits apply. The `fallback_credit_token` of the stopped call is dropped. Any new `extra_headers` displace every earlier header given that way, even `Authorization`. And a resume that alters most request fields is rejected by the API.

## Case B: an automatic resume failed, or you left its stream

Automatic resumes come from `BetaAutoResumeMiddleware`, which sends another request to continue a turn that stopped early. Once such a resume fails or its stream is abandoned, trying again begins the call from the start. You pay for the output again, and tools may execute again.

The thread still retains some of the call's state: its container in every case, plus its `system` and `tools` when that call was the one that created the thread. Before trying again, work through two checks:

1. Did the call start the container? Then use `thread.update()` to set `container` to `None`, or to only `{"skills": [...]}` if it has skills.
2. Did you give the thread a resumption token, and did the thread not keep your message? Then pass the token again.